Seven unfamiliar entries have appeared in the IAM console of a veterinary-scheduling startup. The developer who finds them wonders why Anthropic needs seven ways into one bucket instead of a single all-purpose login.

They belong to customer-owned storage, part of Enterprise Frontier Safeguards (EFS, in beta) on Claude Platform, which keeps a workspace's Sealed Safety Data in the company's own Amazon S3 bucket. Anthropic's access is divided among seven IAM roles, and each role allows one kind of work. The names follow one pattern:

```
anthropic-efs-<RoleDigest>-<ending>
```

`RoleDigest` is a 20-character value specific to this setup, so all seven names share it. The endings are `ingest`, `read`, `maintenance`, `media-erasure`, `verify`, `transcripts` and `review`. To confirm that the set is complete, the developer looks for one role per ending, each with the same digest.